Is a request tied to `claude-haiku-4-5-20251001` or `claude-opus-4-5-20251101` able to load a Skill? Yes, and so is one on `claude-sonnet-4-6`, `claude-opus-4-6`, `claude-opus-4-7`, or `claude-opus-4-8`. Support also covers `claude-haiku-5-5`, `claude-sonnet-5`, `claude-sonnet-5-5`, `claude-sonnet-5-6`, `claude-opus-5`, `claude-opus-5-5`, `claude-opus-5-6`, `claude-mythos-preview`, `claude-mythos-5`, `claude-fable-5`, `claude-mythos-5-1`, `claude-fable-5-1`, `claude-mythos-5-2`, and `claude-fable-5-2`. These are the supported models for Agent Skills through the API, the feature that extends Claude with folders of instructions, scripts, and resources run by way of the code execution tool.